Before jumping versions of the Zoom Video SDK for macOS, a developer should find out which APIs are deprecated, and the reference pages are the place to track them. The advice reads "Track deprecated APIs from reference pages before jumping versions" and appears in the macOS versioning and compatibility reference of the partner-built Zoom plugin for Claude, in the anthropics/knowledge-work-plugins repository.